**Are Claude Enterprise project tags generally available, or do I need to opt in to something on each call?**

They're in beta, and each call has to opt in. Every request to the project tag endpoints must carry this value in the beta header:

```
ce-project-tags-2026-10-09
```

Whether you write it yourself depends on your client. The SDK and the `ant` CLI send it for you, so a Python call such as `client.beta.organization.apps.project_tag_keys.list()` needs no extra header code. If you use either one, you need its latest version. When you build requests without the SDK or the CLI, add the value to the beta header on every request, reads as well as writes.